Parking-garage operators use a dashboard that turns sensor codes into short status lines. The free tier runs on Claude Haiku 5.5 and the paid tier on Claude Opus 5. The developer wants both tiers to reply with no reasoning step and hopes that one setting can serve both.

It can. On the Messages API, Claude Haiku 5.5 (`claude-haiku-5-5`) and Claude Opus 5 (`claude-opus-5`) both turn off thinking with the value `"disabled"`, which means Claude doesn't think at any point in the turn. Both models accept it only at `high` effort or lower, so neither tier can combine it with an effort level above `high`.

```python
# Python SDK
client = anthropic.Anthropic()

for model in ("claude-haiku-5-5", "claude-opus-5"):
    response = client.messages.create(
        model=model,
        max_tokens=1024,
        thinking={"type": "disabled"},
        messages=[{"role": "user", "content": "Gate 2: barrier stuck. Write a status line."}],
    )
```